**How Netomi's ADX architecture divides the work of reasoning**

Netomi builds AI that large enterprises use to help their customers online. Its Agentic Digital Experience (ADX) product, ADX Studio, lets a whole website adapt to each customer as they browse. Founder and CEO Puneet Mehta attributes this capability to three technologies that work together.

The first is a stream-based agentic runtime. It keeps interpreting the scene during a visit, including what the customer is doing, which elements are on screen, and how they relate to one another.

The second is the digital world model. Mehta describes it as a structured graph that holds a brand's products, content, policies, and actions along with the relationships between them. Because of this graph, every page and interaction is understood in the context of the whole brand.

The third is primed reasoning, which means working through much of a brand's complexity in advance and keeping the conclusions in the digital world model. Mehta framed the rationale as a question: "Much of what a model needs to understand about a brand stays the same from one customer to the next, so why reason through it billions of times?"

The pieces connect while a customer is on the site. In Mehta's account, the runtime draws on the prepared work as customers browse and saves live reasoning for what is actually changing. Stable knowledge about the brand has already been reasoned through and stored, so it does not have to be worked out again for each visitor.

Mehta said that the three technologies together deliver sub-second adaptations of the digital experience, at less than 10% of the cost of running the full website through a frontier model live.